`logSize` and `bundleResPath` are platform-specific options of the Zoom Meeting SDK for React Native: `logSize` applies to Android, and `bundleResPath` applies to iOS. The architecture notes of the partner-built Zoom plugin for Claude, in the anthropics/knowledge-work-plugins repository, cite these two when explaining that some options belong to a single platform. The React Native package wraps a separate native SDK on each platform, namely MobileRTC on iOS and ZoomSDK on Android.